**A conversation between two engineers about text appearing mid-loop**

Priya was testing a support agent built on Claude Sonnet 5.6 and the Messages API when she called Tom over. "There's reasoning in my log after the second tool call. I expected all of it at the top."

"That's interleaved thinking," Tom said. "Without it, Claude thinks one time, when its turn begins. With it, Claude can think again whenever a tool result comes back, before it calls something else or answers."

"Why would I want that?"

"Your agent looks up an order, and what it does next depends on whether the order shipped. Reasoning about the result lets it revise the plan to fit what it found. Otherwise it follows whatever it planned before seeing any data."

Priya asked why she could read the text at all. Tom pointed at her Python request, which contained `thinking={"type": "adaptive", "display": "summarized"}`. "That `display` value is the setting for reading it. Any response that follows a tool result can begin with a thinking block about that result."

"I was going to show it to customers so they know something's happening."

"Do they need the reasoning, or only a status line?"

"A status line."

"Then use progress updates. They're for the case where users should see status between calls and no reasoning."

She wanted to know when else the feature should be on her mind. Tom counted three situations: building an agent whose next step hinges on tool output, noticing reasoning partway through a tool loop, and setting output limits or estimating cost for a task with many calls. "You've met the first two today," he said. "The third arrives when you price this agent."